Last week a restaurant handed its linen supplier a paper check. The supplier's owner now worries that this customer will get a late notice for a bill that is already settled. The invoice-chase skill in Anthropic's small-business plugin lists this as a known failure mode. Its PayPal cross-reference only catches payments made through PayPal, so a customer who paid by check or by ACH bank transfer may still appear as overdue in accounts receivable (AR), the record of what customers owe.

The skill tells Claude to put this note in the summary: "PayPal history only — check/ACH payments not verified." It also tells Claude to let the owner confirm before sending. That confirmation step is where the linen supplier can point out the restaurant's check.